**I'm new to these demos and poking around the research agent. When I run `/summarize`, how does it decide which findings to put up front, and how many should I expect?**

Expect five to seven. The `/summarize` command in the research-agent demo of Anthropic's anthropics/claude-agent-sdk-demos repository asks for a part called Key Insights, written as bullet points, which follows the one-paragraph Executive Overview. Its instructions read:

```
### 2. Key Insights (Bullet Points)
- Top 5-7 most important findings
- Ranked by significance
- Each insight should be actionable
```

So Claude is told to pick the top 5-7 findings from the research notes, order them by how significant they are, and make each one something a reader can act on.